`startVideo()`, `stopVideo()` and `muteVideo()` are the video control methods of the Zoom Meeting SDK Web Component View client. The first two start and stop video and take no arguments. `muteVideo(userId, true)` mutes or unmutes a user's video and is host only. All three are awaited in the Component View skill of the partner-built Zoom plugin in anthropics/knowledge-work-plugins.

```javascript
await client.startVideo();
await client.stopVideo();

// host only
await client.muteVideo(userId, true);
```